Before writing a self-service tool for a hotel chain's regional offices, a developer wants to predict which edits to Claude's Slack setup will go through. The Claude Tag API (beta, Claude Enterprise organizations only) edits Claude Tag Bundles. A Bundle's contents are its instructions, repositories, plugins, credentials, and domain entries.

Two questions decide the outcome. The first concerns the Bundle. The on-call Bundle refuses content changes, a Bundle with an unsupported attachment (such as one to a project) refuses all except deleting credentials, and a Bundle that Claude Tag manages for itself returns `404`. The second concerns the Claude organization. One with restricted changes, such as one that stores data outside the US, can't add repositories, plugins, credentials, or domain entries. Her tool should handle the two groups of refusal separately: claude.ai for the first, and the Anthropic account team for the second.